**Tool search with `defer_loading` on the Claude API**

Tool search, used together with `defer_loading`, is the cost lever for applications whose requests carry many tool schemas or heavy ones. It adds a search step for finding tools. That step pays off only when the schemas are large enough: under roughly 10K schema tokens it is just overhead, and tool search should be skipped.